`statuses[]` is an optional query parameter of List Dreams, the Claude API's beta `GET /v1/dreams` endpoint. It takes `BetaDreamStatus` values and limits the response to dreams whose status matches one of them. More than one status is given by repeating the parameter in the query string. When it is omitted, dreams of every status are returned.

```
GET /v1/dreams?statuses[]=pending
```